**`id` and `toolUseId` in MCP sampling**

The `id` field of a `ToolUseContent` block, the assistant's request to call a tool, is a unique identifier for that tool use in Model Context Protocol (MCP) sampling. It exists to match tool results to their tool uses. On the other side, the `toolUseId` of a `ToolResultContent` block MUST match the ID from a previous `ToolUseContent`. Both interfaces are deprecated as of protocol version 2026-07-28 (SEP-2577) and remain in the specification for at least twelve months.